**When the running total suddenly drops**

An IT help desk keeps one long-lived agent open through a shift and wipes the conversation between tickets. Dana, who maintains it, notices that the cost counter falls sharply after each wipe and suspects a bug.

This is expected in the Claude Agent SDK's streaming input mode, where one `query()` call carries many user turns and each turn emits a result message. The running totals, `total_cost_usd` and `modelUsage` (`model_usage` in Python), start over each time the app sends `/clear`, `/reset`, or `/new`. Nothing else inside the call resets them.

The `/clear` turn's own result covers only what has run since the reset, and it carries a new `session_id`. Every later result keeps counting from that reset. For a whole-shift estimate, Dana adds the last result before each `/clear` to the call's final result.